**Briefing: version control, issue tracking and cloud servers recommended by claude-automation-recommender**

The claude-automation-recommender skill, shipped in the Claude Code Setup plugin, keeps a reference of MCP (Model Context Protocol) servers, which link Claude to external tools and services. This briefing covers five of its entries for code hosting, issue tracking and cloud infrastructure.

*Code hosting.* GitHub MCP is intended for GitHub-hosted repositories that need issue or PR integration. A `.git` directory with a GitHub remote identifies such a repository. The skill recommends the server for issue-driven development, PR review and merge workflows, GitHub Actions pipeline access and release management. According to the reference, Claude can use it to create issues, review PRs, check workflow runs and manage releases. Repositories hosted on GitLab get GitLab MCP.

*Issue tracking.* Linear MCP serves teams that track issues in Linear. Issue references in the form `ABC-123` point to a Linear workspace. Further reasons to recommend it are sprint planning with backlog management, and creating issues automatically from TODOs in code.

*Amazon Web Services.* AWS MCP is for managing AWS infrastructure. Four conditions prompt the recommendation: `@aws-sdk/*` packages among the dependencies, infrastructure as code written with Terraform, CDK or SAM, Lambda development of serverless functions, and use of the cloud data services S3 or DynamoDB.

*Cloudflare.* Cloudflare MCP covers four Cloudflare products, and a project that uses any of them is a candidate. Workers run edge functions, Pages hosts static sites, R2 provides object storage and D1 is an edge SQL database.